# Design note: trimming both ends of a triage agent on Claude Sonnet 5

An agent spends tokens on what it carries into each request and on what it writes out. Anthropic's measurements on a 20-issue triage job, run on Claude Sonnet 5 with prompt caching on for the catalog and format tests, put numbers on both.

**Input: tool definitions.** Caching did not make idle definitions free. Loading every definition took a run from $0.55 with 7 tools to $1.02 with 502, close to twice as much. A separate test attached a public GitHub MCP server through the MCP connector. Deferring its toolset, so the definitions were not loaded, brought the run from $0.70 to $0.56 (20% less) with equal accuracy. No tool search tool was in those requests, and the deferred runs never touched the server's tools, while each loaded run called `issue_read` 3 or 4 times.

**Output: answer format.** A thorough memo under six headings was the expensive choice. It consumed six times the output tokens of a two-line label-and-summary answer and cost 2.8 times what a one-line answer did. The one-line instruction opened like this:

```text
Finish with exactly one line in this form: DECISION | LABEL | REASON
```

DECISION and LABEL each came from a fixed list of values, REASON was a single clause under 15 words, and the instruction closed with "Output nothing after that line."

**Design.** Keep the tools the agent actually calls loaded, defer the unused ones, and ask for the single line unless someone needs the memo.